On a whiteboard at a drone mapping firm, someone has drawn two boxes, "bucket checked" and "bucket in use," and wants to know which request and which status go in each.

For an Amazon S3 bucket used as customer-owned storage under Enterprise Frontier Safeguards (EFS, in beta), the Admin API has one step per box. Activation comes first. It is a request with no body, during which Anthropic checks the bucket, its KMS key, and the roles for Sealed Safety Data. If everything passes, the status becomes `available`. Attachment comes second, once for every workspace that should store its Sealed Safety Data there, and a successful attach makes the status `active`.

The whiteboard needs a footnote under the second box. An attach isn't immediate, and `active` doesn't show that it has taken effect. New objects under `slab/` or `safeguards-data/slab/` show that, unless another workspace already sends data to the bucket.